"I found a guide that names Fable first, but where is the one for Mythos?" The question came from a backend engineer at a museum, whose audio-tour script generator was due to move from an earlier Claude version to Claude Mythos 5.2. He had scanned the list of migration guides twice looking for a title with that model alone.

The guide he had already found was the right one. In the Claude Platform documentation, Claude Fable 5.2 and Claude Mythos 5.2 are covered together in a single document, the Claude Fable 5.2 and Claude Mythos 5.2 migration guide. A developer upgrading to either model opens that same guide.

This pairing is the only combined entry on the list. Claude Opus 5.6, Claude Sonnet 5.6 and Claude Haiku 5.5 each have a migration guide to themselves.